**Q: Full tool list for Addepar MCP?**

Addepar MCP, Addepar's connector that brings portfolio data into Claude, provides 15 tools according to its Claude marketplace listing. Eleven have names beginning with `get_`:

- `get_all_entities`
- `get_current_user`
- `get_exposure`
- `get_ownership_graph`
- `get_performance_attribution`
- `get_portfolio_attribute_metadata`
- `get_portfolio_data`
- `get_private_fund_cash_movements`
- `get_transaction_attribute_metadata`
- `get_transactions`
- `get_upcoming_private_fund_capital_activity`

The other four begin with `search_`:

- `search_addepar_product_docs`
- `search_entities`
- `search_portfolio_query_attributes`
- `search_transaction_query_attributes`

Investment professionals use the connector by asking Claude questions in plain language, and the listing says the answers are grounded in their firm's Addepar data.